**Worked example: a two-count California complaint in the claim-chart skill**

Suppose in-house counsel uses the claim-chart skill, part of the Litigation Counsel plugin in Anthropic's claude-for-legal repository, on a California complaint pleading breach of contract and fraud. The skill's `element-templates.md` supplies baseline element lists for common civil causes of action and affirmative defenses, but it says that the jurisdiction's pattern jury instruction or governing statute controls. In California the pattern is CACI; elsewhere it could be NYPJI (New York), a federal circuit's pattern charge, or a state-specific pattern.

*Count one.* Claude selects the breach of contract template, based on the Restatement (Second) of Contracts and CACI 303: existence of a contract, plaintiff's performance or excuse for nonperformance, defendant's breach, causation, and damages. The caveat notes that some jurisdictions break formation into offer, acceptance, consideration, and mutual assent, each pleaded separately. A statute of frauds writing requirement, which may apply to certain contract types, is a defense and not part of the prima facie case.

*Count two.* The fraud template rests on Restatement (Second) of Torts § 525 and CACI 1900: misrepresentation of material fact (or actionable omission), knowledge of falsity (scienter), intent to induce reliance, justifiable or reasonable reliance, and damages proximately caused by that reliance. Particularity in pleading is required under Fed. R. Civ. P. 9(b) and most state equivalents. Some jurisdictions separate affirmative misrepresentation from omission, which is actionable only with a duty to disclose.

*Confirmation and record.* Before mapping, Claude asks whether the local pattern instruction adds, drops, or rewords any element, and revises the lists if it does. The chart's `_elements` sheet then shows each template used, the instruction or statute consulted, and any jurisdiction-specific changes.